Pressing Ctrl-C on a furniture retailer's assembly-guide agent ends the process without any cleanup, and the notes it wrote a moment earlier never get saved. The developer assumed the library would catch the interrupt. In a Claude Managed Agents self-hosted environment, `EnvironmentWorker` (the SDK loop that runs tools and syncs memory stores, the agent's persisted files) installs no signal handlers. The application maps SIGTERM and SIGINT to cancellation: TypeScript aborts the `signal`, Go cancels the context, and Python cancels the task running `run()` or `handle_item()`. In Python:

```python
task = asyncio.create_task(EnvironmentWorker(client, workdir="/workspace").handle_item())
loop = asyncio.get_running_loop()
for signum in (signal.SIGINT, signal.SIGTERM):
    loop.add_signal_handler(signum, task.cancel)
with contextlib.suppress(asyncio.CancelledError):
    await task
```

A cancelled worker still uploads changed files and removes its store directories, while a killed one performs no teardown.